Before code can send any request to the Anthropic API, the developer needs a secret credential. That credential is called an API key, and the place to generate it is the Claude Console. Someone who has never used the Console can create an account there first, and someone who already has an account signs in and makes the key.